A platform engineer named Tomas moved his team's Claude apps gateway onto an existing ECS cluster that uses the EC2 launch type, and skipped creating a task role. Every Amazon Bedrock request now returns 502, and the gateway log says `Could not load credentials from any providers`.

Without a task role, the gateway's credentials come from EC2 instance metadata. IMDSv2, the instance metadata service, has a default hop limit of 1, and that limit stops the credential lookup inside a container. The same failure appears when a gateway pod runs on an EKS node without IRSA, the mechanism that ties an IAM role to a Kubernetes service account.

The preferred fix is an ECS task role, or IRSA on EKS. Fargate task roles and IRSA don't use instance metadata, so gateway deployments built on them never hit this error.